How can an app tell whether the email address from a token refresh is still trustworthy as verified? In the beta for signing in with Claude, the answer comes from a comparison with data stored earlier. If the refreshed address differs from the one recorded at the person's sign-in, handle it as unverified. If it is identical, handle it exactly as you did then. This works only if each sign-in records the address together with the presence or absence of the `email_verified` claim in its ID token.